**The summary mentions my tool call, so why can't the API find it?**

Frustrated asker here. With threshold compaction on the Messages API (beta, the `compact_20260112` edit), I delete everything ahead of the `compaction` block. My async render job then reported back and the request failed. Shouldn't the summary have covered it?

*Answer:* A summary doesn't let the API pair a `tool_result` with its call. If an async call was still running at the block, meaning its latest `tool_result` had `status: "running"`, the API needs the original messages to match later results. Once they're dropped, the request returns the `unexpected tool_use_id` error. Pass the block back as usual, keep all the original messages before it, and go on keeping them after the call ends.